The Stewdio listing in the Claude marketplace, which presents a plugin for creating motion graphics, brand assets and animations, carries a warning for users. It reads: "Only use plugins from developers you trust. Anthropic does not control which tools developers make available and cannot verify that they will work as intended or that they won’t change."